# Design note: provider-specific credential errors in Claude Code, before and after v2.1.273

Claude Code has dedicated authentication messages for AWS and Google Cloud, and version 2.1.273 is the dividing line for when they appear.

**AWS.** Before v2.1.273, `AWS credentials expired or invalid` and `AWS authentication failed` were shown only when `awsAuthRefresh`, the configured command for refreshing AWS credentials, was in place. On current versions the recovery steps cover both setups: run the named command if one is set, or refresh the credential yourself.

**Google Cloud.** Before v2.1.273, a 401 from Google Cloud's Agent Platform produced the generic `Please run /login` or `Failed to authenticate` message. That advice can't refresh Google Cloud credentials. The dedicated message names the credentials involved:

```text
Google Cloud credentials expired or invalid · refresh your Google Cloud credentials (application default sign-in, or the key file in GOOGLE_APPLICATION_CREDENTIALS) and retry · API Error: 401 ...
```

**Message structure.** All three messages pair a fixed opening with a variable middle. The leading phrase identifies the error and stays stable. The action hint that follows differs from one setup to another, so it guides the fix but makes a poor identifier.

**Credentials the user doesn't own.** One form of the hint states that credentials are managed by this environment. It can appear in any of the three messages, and it means the app that launched Claude Code owns the credential. The usual refresh steps don't apply in that situation. The two available actions are to retry and to contact your administrator.